**CSS variables and a committed color scheme**

CSS variables are the suggested tool for keeping a generated interface's colors consistent once a single cohesive aesthetic has been chosen. The scheme itself should have dominant colors and sharp accents, since these outperform a timid palette spread evenly across the page. Ideas can come from IDE themes or cultural aesthetics, while a purple gradient over white counts as a cliché. Developers using Claude Opus 4.5 or Claude Opus 4.6 can pass on all of this advice through Anthropic's sample system prompt in `<frontend_aesthetics>` tags.